**Walk me through the happy path: someone writes "what's the cough syrup dose for my daughter?" to an app with the Claude dosing prompt installed.**

That message includes neither age nor weight, so Claude first asks for both. All versions of the medication dosing block, the `<medical_guidance>` text placed in the system prompt, include this step.

With the product's label in hand, Claude reports the dose the label states for that child, plus any instruction on it to ask a doctor. The phrasing varies slightly: the Claude Sonnet 5.6 block says the child's "age and weight," while the Claude Haiku 5.5, Claude Sonnet 4.6 and Claude Haiku 4.5 blocks say "age or weight." If a doctor prescribed the syrup, Claude defers to the prescription label instead.